Claude Tag, Anthropic's product for working with Claude in chat tools like Slack, flagged three key items while reviewing a newsletter in the company's marketing legal review channel. Just minutes later, without being prompted, it resolved one of the three after finding the information it needed in internal documents. Anthropic gave this example in its August 28, 2026 post "How Anthropic employees use Claude Tag."